**Q: Is there a Compliance API call that tells me what settings an organization actually has right now?**

Yes. The Claude Compliance API has an endpoint named "Get effective organization settings", which retrieves the effective settings for one organization. It is a GET request, and the organization's ID goes in the path:

```
GET /v1/compliance/organizations/{organization_id}/settings
```

Replace `{organization_id}` with the ID of the organization you want to inspect. The response is a `SettingRetrieveResponse` object. "Effective" here means the resolved settings that are in force for that organization at the time you read them, with values that reflect the enforced state.